**Enterprise needs matched to Claude features, July 2024**

Connecting a model to specialized applications was covered by tool use, and working with sensitive information was covered by enterprise-grade security and data handling. Long inputs had a context window of 200K tokens, and multimodal input was supported as well. Together these four were named as Claude's main capabilities for enterprises in the evaluation set of the Claude Cookbook RAG (retrieval augmented generation) guide, which was published on July 2, 2024 and reflects the Claude 3 generation of models.